# The four steps of measuring Claude Code's ROI

The Claude Code ROI guide, kept in the anthropics/claude-code-monitoring-guide repository, ends by naming four steps for measuring return on investment. The configuration and queries it supplies show what several of them look like in practice.

The first step is to enable telemetry right away; the guide notes that console output alone already gives basic insights. For a whole organization, its example `managed-settings.json` sets `"enabled": true` in a `telemetry` block. The same block has an `endpoint`, a placeholder URL for the company's OpenTelemetry collector on port 4317, and a `headers` entry of `"Authorization": "Bearer ${OTEL_TOKEN}"`. A separate `exporters` block sets both `metrics` and `logs` to `"otlp"`, the OpenTelemetry protocol.

Prometheus is the second step. The guide treats it as the tool for real measurement, since its dashboards and queries reveal the full picture. The example script `fetch-claude-metrics.sh` uses three such queries:

```
sum(claude_code_cost_usage_USD_total)
sum(claude_code_token_usage_tokens_total{type="input"})
sum(claude_code_token_usage_tokens_total{type="output"})
```

They return total cost, input tokens and output tokens, in that order. The two token queries read one metric and differ only in the `type` label.

Third, the guide says to follow productivity metrics as well as cost metrics, because an ROI equation has two sides and both are needed. The three queries above concern spending and token use, so they describe only part of what has to be tracked.

The last step is automated reporting for regular reviews, in which Claude generates the insights from the collected data.